**`anthropic-user-profile-id` in the Claude Agent SDK and Claude Code**

`anthropic-user-profile-id` attributes a request to an end customer's user profile. For the Claude Agent SDK or Claude Code, add it as a custom header on the requests they make:

```text
anthropic-user-profile-id: uprof_011CZkZCu8hGbp5mYRQgUmz9
```

A custom header applies to the whole process, so run a separate process for each end customer. Authenticate with a credential from the organization that created the user profile, not a claude.ai login. On Amazon Bedrock, contact your account team instead.